**Pushback prompts for Claude Code**

Pushback prompts press Claude Code to improve on its first solution, which the Claude Code team advises against simply accepting. Three of them work well:

- "Grill me on these changes and don't make a PR until I pass your test." Claude validates your understanding before shipping.
- "Prove to me this works." Claude diffs behavior between `main` and your feature branch.
- "Knowing everything you know now, scrap this and implement the elegant solution." This one is useful after a mediocre first attempt.